A graduate student dropped from Ultra to the Free plan over the summer. Her Claude profile now looks bare, and a classmate says the link to her statistics simulator no longer opens.

This is how Claude profiles, which are in beta, work on the Free plan. She keeps her username, but the artifacts she added don't show on the profile, their public links may stop working, and she can't add or update any.

On Free she can still take things away: she can remove her name, bio, links, or collections and make the profile private. She can't add or change those details. She should think before switching the profile to private, since making it public again requires a Pro, Max, or Ultra plan.